A team may see Claude contribute in a channel even though nobody tagged it. That can happen after Claude has become active in the channel and notices a way to be useful. Unprompted help of this kind is part of Claude Tag, alongside the more common pattern in which a person tags Claude in a thread with a request. Each channel has its own setting for how proactive Claude is.